**Scripting it: from agent name to session ID**

*I want a shell snippet that needs no copy-pasting of IDs. My self-hosted Claude Managed Agents server has an agent called "Quickstart agent". How do I end up with a session ID in a variable, using `ant`?*

Capture each ID with command substitution. First resolve the agent's name to its ID, and then create the session and keep only its `id`:

```bash
AGENT_ID=$(ant beta:agents list --format raw \
  --transform 'data.#(name=="Quickstart agent").id' --raw-output)
SESSION_ID=$(ant beta:sessions create --agent "$AGENT_ID" \
  --environment-id "$ENVIRONMENT_ID" --transform id --raw-output)
```

`ENVIRONMENT_ID` has to be set before the second command. On the Docker Compose stack, it is the ID of the environment named `compose-sandbox`, which `ant beta:environments list` returns. Keep `ANTHROPIC_BASE_URL` and `ANTHROPIC_API_KEY` set for your server, because without them `ant` calls the hosted service.